**Setting up a feed of administrator changes**

A platform engineer at an online retailer wants her internal dashboard to show when someone saves a new Claude Desktop permission policy, so she can match those saves to support tickets. The Compliance API's Activity Feed records such saves, along with sign-ins and role changes, but she needs the Primary Owner to set it up.

The Primary Owner's steps are:

1. Switch to the organization that holds the Claude Desktop deployment and go to **Organization settings > API** (https://claude.ai/admin-settings/api-access).
2. Turn on the **Compliance API** switch.
3. Create a key with this scope:

```
read:compliance_activities
```

One check comes before step 2. The switch starts Compliance API recording in every organization under the same parent organization, so the Primary Owner should first review what it captures in the company's other organizations.